**Reading an empty Activity Feed**

An engineer turns on Access Transparency for an organization that uses Claude, opens the Activity Feed a little later, and finds no events. Access Transparency is the record, delivered through the Compliance API, of access to customer data by Anthropic personnel. An empty feed has several possible explanations, and "no access happened" is only one of them.

**Recording may not have begun.** Access Transparency starts recording within 2 hours after it turns on. The first two hours are therefore too early for a meaningful check.

**An event may be in transit.** Each event arrives in the Activity Feed within 2 business days of the access that it records. For an access on a Friday, that window extends into the following week.

**The data may be out of scope.** The record extends only to what Access Transparency covers. On Claude Platform it has no record for data in customer-owned storage, meaning a bucket in your own cloud account. "Claude Platform" is a defined term for Enterprise Frontier Safeguards (EFS, in beta): it denotes the Claude API, set up in the Claude Console. Because EFS requires customer-owned storage, the data in an EFS workspace's bucket on Claude Platform falls under this limit.

Related settings run on their own delays, which matters when several were changed in one sitting. A change to Anthropic Human Review, in which a small, specialized Anthropic team can review automated findings, takes up to 2 hours to apply. A customer-managed encryption key takes up to a day to take effect on a workspace that already serves traffic. Checks and the move to production should be scheduled around whichever of these times apply.